**Q: I just cloned claude-quickstarts and want to try the assistant-ui Managed Agents demo. I'm assuming I have to sign up for some third-party services and collect keys first?**

No. The only credential that the assistant-ui quickstart for Claude Managed Agents needs is Anthropic auth; it uses no third-party credentials. Start the app with:

```
npm run dev
```

Then open `localhost:3000` in a browser and drag the bundled sample file, `sample_data/sales.csv`, into the chat. Ask the spreadsheet analyst a question about the data. Each time it wants to run a shell command, you approve that command inline in the chat before it runs.